**Local tool calls from Claude Code cloud sessions: macOS and Linux, correct? Which plans?**

Correct. Anthropic's Claude changelog entry of November 30, 2026 names macOS and Linux as the operating systems for local tool calls, which are the file operations and commands that a Claude Code cloud session carries out on your own computer. The plans it names are Pro, Max, and Ultra. The feature was announced as a research preview, and it works while the Claude desktop app is open and connected on the Mac or Linux machine in question.